Raising a goal after proving it should not cost a run the result it already has. Suppose the newest [GOAL] in the ledger is unproved, or is marked PROVED without two [AUDIT] certifications and its proof does not survive the judge's check. If an earlier, different goal still stands as PROVED and in force, it is made the main claim of `proof.md`; with several such goals, the most recent one is chosen. This is the fallback written into the DRAFT BRIEF of `/math-proof:siege` in the math-proof plugin for Claude Code.